A screenwriting tool lets writers revise a note they sent ten turns ago, and requests to the Claude API now fail after such revisions. The developer would like the requests to go through anyway.

The cause is the preserved-thinking check, which ties each thinking block to the conversation that produced it. Where the check is enforced, a request containing an invalid edit is rejected by default.

The alternative is to opt into dropping the failing blocks. A request field does this, and both that field and the response's list of dropped blocks need a beta header. Dropped blocks are not billed. The session can still end up more expensive, because the model may think again to rebuild the reasoning, and the messages cache changes from a dropped block onward.

Which models are checked, and what a failed check does, change with releases. The Preserved thinking documentation gives the current behavior, field and header.